**Q: Already parsing `user.message` from Managed Agents session events. Do the agent's replies need a different parser?**

For text replies, the same code works. In the Claude Managed Agents beta, List Events (`GET /v1/sessions/{session_id}/events`) returns the agent's reply as an `agent.message` event with the same four fields that a `user.message` event has: `id`, `processed_at`, `type` and a `content` array.

```json
{
  "id": "sevt_011CZkZHPq1jCdq5mbRTjiVn",
  "content": [
    {"text": "Let me look up order #1234 for you.", "type": "text"}
  ],
  "processed_at": "2026-03-15T10:00:00Z",
  "type": "agent.message"
}
```

Use `type` to tell the speakers apart, and take the reply from the `text` of each text block in `content`. Other agent activity arrives under its own event types, such as `agent.thinking` and `agent.tool_use`.